**Pointing the SDK at my own directory, binary, and settings**

*Our build box keeps the Claude Code executable in an odd location, and jobs run against different checkouts. Which Python Agent SDK options control that?*

Four fields of `ClaudeAgentOptions` cover it:

- `cwd` sets the current working directory.
- `cli_path` gives a custom path to the Claude Code CLI executable.
- `settings` takes a path to a settings file or an inline JSON string.
- `extra_args` passes additional arguments directly to the CLI.

The first three default to `None`. `extra_args` has the type `dict[str, str | None]` and defaults to `{}`.

```python
from claude_agent_sdk import ClaudeAgentOptions

options = ClaudeAgentOptions(
    cwd="/builds/checkout-a",
    cli_path="/opt/tools/claude",
    settings="/builds/agent-settings.json",
)
```